**Which Skills API endpoint returns usage stats? I want a dashboard showing how often each Agent Skill gets used.**

There isn't one to call: the Skills API doesn't currently provide usage analytics. To get the data, build logging into your own application and record which Agent Skills are included in each request it sends to the Claude API. Those logs can feed your dashboard. Label the metric carefully, because what this logging tracks is which Skills were included in requests. It supports the monitoring step of the Skill lifecycle, together with user feedback and periodic reruns of your evaluations.